A language school's IT lead plans to register three separate Claude Platform accounts: one for the essay-feedback tool, one for the admissions chatbot and one for experiments. She wants the three kept apart but dreads managing three bills.

Workspaces solve this inside a single organization. A workspace organizes API usage for one project, environment or team, while billing and administration stay centralized. An organization admin creates a workspace for each of the three efforts, then assigns members, service accounts, Developer API keys and resource limits to each one.

There is plenty of room to grow. An organization can have up to 1,000 workspaces by default. Archived workspaces aren't counted toward that maximum, and the default workspace that every organization has isn't counted either.